**Briefing: patent searching in the ip-legal fto-triage skill**

*What it is.* `fto-triage` is a skill in the ip-legal plugin of Anthropic's claude-for-legal repository. It runs a freedom-to-operate triage, meaning a structured first look at potentially blocking patents that registered patent counsel must evaluate before anyone relies on it.

*What decides the search.* Before triage, Claude is told to read the practice profile at `~/.claude/plugins/config/claude-for-legal/ip-legal/CLAUDE.md`. Its `## Available integrations` heading determines which searches are possible. The same file supplies the user's role (lawyer or non-lawyer, which alters the work-product header and the non-lawyer gate), where the practice is registered and enforces, the patent outside counsel used for routing, and the decision posture. The skill never concludes "does not infringe."

*What is searched.* The preliminary search runs across the technical description of the product. If the user has offered something vague, such as "a database," the skill has Claude press one time for what the thing does, how it does it and which piece might be novel, on the ground that patent claims live at that level.

*With Solve Intelligence connected.* Claude is to run the preliminary search and note four details: the date of the search, the query used, the jurisdictions covered, and any date window, such as current in-force patents or recent published applications.

*With another patent-research MCP connector.* If one is available, for example Google Patents Public Datasets or a PatSnap export, the skill says to use it.

*With nothing connected.* Claude must state explicitly that no search integration is available. The instruction adds: "Do not infer patents from model knowledge and present them as search results."